**Making a saved agent available to both threads and plans**

A saved agent that should serve both as a spawned session thread and inside workflow plans has to be listed twice in Claude Managed Agents, because nothing is copied between the two lists. Either list tops out at 20 agents, starts as null, and names no predefined agents when it is null or empty. In a `multiagent_20261001` configuration sent to the beta endpoint `POST /v1/agents` (header value `managed-agents-2026-04-01`), the lists are the `predefined_agents` fields of `subagents` and of `workflows`.

```json
{
  "type": "multiagent_20261001",
  "subagents": {"type": "enabled", "predefined_agents": ["<agent-id>"]},
  "workflows": {"type": "enabled", "predefined_agents": ["<agent-id>"]}
}
```